The 50,000-character threshold in Claude Code applies to MCP calls that finish in the foreground on tools that don't declare `anthropic/maxResultSizeChars`, the annotation a tool uses to set its own size limit. A successful result with no image content that runs longer than 50,000 characters is saved to a file, whatever its token count. Setting `MAX_MCP_OUTPUT_TOKENS` leaves this threshold unchanged. A call that Claude Code has moved to a background task instead reports its result through the task notification.